Outputs that look as if they came from a lawyer's own desk depend on specific setup answers: actual materiality cuts, actual resolution language and the actual house format. Generic answers leave defaults in place for the materiality threshold, issues-memo format, consent style and closing-checklist structure, because all of the plugin's commands draw on one configuration written at setup. That is the reasoning Anthropic's corporate-legal plugin, in the claude-for-legal repository, gives in its `cold-start-interview` skill for answering the interview in detail.